Credentials or secrets left in code, flaws in authentication and authorization, path traversal and insecure deserialization are among the problems that Anthropic's Engineering plugin looks for in a code change. The same checklist includes SQL injection, cross-site scripting (XSS), cross-site request forgery (CSRF) and server-side request forgery (SSRF). Together these items make up the security dimension of the code-review skill in the GitHub repository anthropics/knowledge-work-plugins.